**No place to put a name when Claude clicks through a checkout**

A tester at an online flower shop wants `claude-opus-5-6` to walk through the checkout in a browser, and later in the shop's desktop point-of-sale program. Her helper function builds every entry of the Claude API `tools` array the same way and insists on a name for each, with one entry planned per action.

The browser use and computer use tools have a different shape. Each is a client toolset: a single entry in `tools`, with no `name`, that declares a fixed set of member tools. One entry therefore brings in the whole group, and her helper needs a branch that omits `name`.

Optional settings sit at two levels. The toolset entry itself accepts `cache_control` and `allowed_callers`. The `defer_loading` setting is made for each member, so it belongs with the individual member tools.